Two minutes is how long to wait for the proxy to reload its certificate while moving a Claude Enterprise MCP tunnel on Docker Compose to a certificate authority (CA) added by setup. Past that point, recreate the proxy and tunnel client containers. Within the window, keep running this command in the deployment directory:

```bash
docker compose logs --since 1h mcp-proxy
```

The entry you want is `TLS certificate reloaded`, and it counts only when its time is after setup ran. On research preview tunnels, the procedure applies from release 3.0.0.